Which identifiers does a veterinary-notes app need to keep once a clinic has linked its Claude organization? The developer saved only one string during testing and now can't tell what it points to.

Linked billing in Claude Platform OAuth (beta) involves two separate records for each customer:

- **User profile** (`uprof_…`): the app owner creates it in their own organization in order to link that customer.
- **Connection** (`connection_id`, `ocon_…`): linking creates it, and it ties the clinic's Claude organization to that user profile.

The prefix reveals which one the developer saved. Both should be stored when the clinic links. Later management, from the Claude Console or from the app's back end, relies on them: a status check takes the user profile ID, and a revocation request can end one specific connection by its `connection_id`.